Nothing in the response needs to change for a control's verdict to move. In a two-run sample of the Compliance API's daily Security posture check, `oauth_conditional_access` returns `state` `review_due` both times. What differs on run 2 is that the row 10 placeholder stored on run 1 now fills in for the absent activity. You act once on `review_due`, under an Expected verdict from row 5.